An executive assistant at a custody bank manages the calendar of a technology director who wants to attend finance-focused meetings on the Model Context Protocol (MCP). The assistant needs to know how much warning to expect, whether a junior engineer can come along, and what rules the attendees should be briefed on.

For the MCP Financial Services Interest Group (FSIG), the answers are short. Calendar entries for its meetings are published at least seven days ahead, which leaves a week or more to clear the slot. Meetings are open to all, so the engineer may join too. Two policies apply to the meetings: the Code of Conduct and the Antitrust Policy. Under the MCP Antitrust Policy, competitively sensitive or non-public business information, including pricing, costs, margins, customer lists, market segmentation and competitive strategy, is out of scope for the group.